Boris Cherny, the creator of Claude Code at Anthropic, compared past and present developer-productivity gains in his Office Hours conversation with Spotify's Niklas Gustavsson. Back in the day, he said, a big win for a large team was a few percentage points, if you were lucky enough to be able to measure it. People were now seeing improvements of many dozens or hundreds of percentage points. Cherny said teams want to attribute those gains by working out the tokens, the hours and the productive output involved.